Imagine a pipeline on GitHub Actions with a step that sends a prompt to Claude. What credential does that step use? It can use a short-lived Anthropic access token, obtained during the run itself. The run starts by getting a signed identity token from GitHub, issued at `https://token.actions.githubusercontent.com`, and then swaps it for the Anthropic token before calling the Claude API. The Claude Platform feature that makes this swap possible is called Workload Identity Federation, abbreviated WIF.